To read what was exchanged in one local session, turn by turn and starting from the oldest turn, send a GET request that places the session's identifier in the URL path as `local_session_id`. Include the `anthropic-version` header; `x-api-key` is listed as optional. Oldest-first is the default order, so no sort parameter is needed for a chronological transcript. The Claude Compliance API calls this operation "Retrieve local session messages", and its path is:

```
GET /v1/compliance/apps/sessions/local/{local_session_id}/messages
```